**Group or filter when chat and session tags should count?**

Both choices can bring chat and session tags into a Claude usage or cost report, and they differ in what reaches the URL. A filter such as `tags[claude_apps][cost_code][]=CC-4410` exposes `cost_code` and `CC-4410`, which can then appear in request logs. Grouping with `group_by[]=tags.claude_apps[cost_code]` and reading the rows for `CC-4410` exposes only the key, within the limits on grouping. In each form, the word that includes chat and session tags is `claude_apps`, used instead of `claude_project` in Claude Platform's Usage and Cost Analytics API (beta, header `analytics-usage-cost-2026-08-24`).